**Why MCP groups meet on different schedules**

One Model Context Protocol (MCP) group might gather every week as a specification release approaches, while another, just exploring a topic, meets once a month or does most of its work asynchronously. Both patterns are allowed. Frequency, format and duration are left to the group's Leads, its operational leadership, who weigh what the group needs and where it stands in its lifecycle. The absence of a required schedule for Working Groups and Interest Groups comes from SEP-2149, the Final governance and charter proposal created 2025-01-15 and kept as a historical record.